**`with_options()` and the `open_telemetry` option**

`with_options()` in the Anthropic Python SDK replaces the whole `open_telemetry` option. It does not merge the new value with the client's existing tracing settings. To change one key, such as `conversation_id`, and retain the rest, spread the client's current value into the new dictionary:

```python
conversation = client.with_options(
    open_telemetry={**client.open_telemetry, "conversation_id": "conv_sky_0001"}
)
```

`client.open_telemetry` holds the settings that result once constructor arguments and the `ANTHROPIC_OPEN_TELEMETRY*` environment variables merge. The SDK's OpenTelemetry tracing is in beta.